**What needs Claude Code v2.1.310 when feature-flag fetching is off**

If you've set `DISABLE_TELEMETRY` or `CLAUDE_CODE_DISABLE_NONESSENTIAL_TRAFFIC`, or you use Claude Code on Microsoft Foundry, Google Cloud's Agent Platform, Claude Platform on AWS, or Amazon Bedrock, check your version before relying on a plugin's background watchers. With feature-flag fetching off, v2.1.310 is the earliest release that supports them. These watchers are plugin monitors: session-long shell commands whose printed output reaches Claude as notifications.